Diego wrote a check meant to inspect each shell command his Claude Code subagent runs. His script looks at `$1`, expecting the command as an argument, and never catches anything.

The script is reading from the wrong place. Claude Code passes hook input to hook commands as JSON on stdin. For a `PreToolUse` hook, which runs before a tool call, a script guarding Bash should read stdin and pull the command being executed out of `.tool_input.command` with `jq`. The validation script of the `db-reader` subagent example does it this way:

```bash
INPUT=$(cat)
COMMAND=$(echo "$INPUT" | jq -er '.tool_input.command // ""') || { echo "Blocked: can't read hook input" >&2; exit 2; }
```

`INPUT=$(cat)` captures the JSON. After the second line, `$COMMAND` holds the shell command, and Diego can test it against whatever patterns he wants to block.